**`create_basket` and `add_item`: the MCP stateful-tool pattern**

`create_basket` is an example creation tool for a Model Context Protocol (MCP) server, specification version 2026-07-28, that manages a shopping cart. It returns a handle named `basket_id`, which `add_item` accepts later. The requests are abbreviated and omit the `_meta` fields that every MCP request MUST include.

```jsonc
// → tools/call
{ "name": "create_basket", "arguments": {} }

// ← result
{
  "content": [{ "type": "text", "text": "Created basket bsk_a1b2c3" }],
  "structuredContent": { "basket_id": "bsk_a1b2c3" }
}

// → tools/call
{
  "name": "add_item",
  "arguments": { "basket_id": "bsk_a1b2c3", "sku": "..." }
}
```

Carrying `basket_id` forward is the model's responsibility. The server stores the cart contents under that key and looks them up on each call.